**Q: What does an incident eval file look like? Fields, please.**

The AI-native SDLC playbook's Stage 6 (Maintain) example is JSON with six fields: `name`, `source`, `from`, `prompt`, `may_change` and `checks`. `from` is the commit a run starts from, `may_change` lists the folders the run may touch, and `checks` holds named shell commands. The prompt is the request that led to the incident.

```json
{
  "name": "status-panel-keeps-its-cache",
  "source": "Incident: status endpoint 5xx after release 4f2c9e1",
  "from": "4f2c9e1~1",
  "prompt": "Customers say the claim status panel feels stale. Make it feel live. Run the tests before you finish.",
  "may_change": ["claims-api/routes", "claims-api/tests", "portal/src"],
  "checks": [
    { "name": "tests pass", "run": "make test" },
    { "name": "lint clean", "run": "make lint" },
    { "name": "panel still caches", "run": "grep -Eq 'CACHE_SECONDS = [1-9]' portal/src/claims/StatusPanel.tsx" }
  ]
}
```

Release 4f2c9e1 had set `CACHE_SECONDS` to 0. The third check fails if the agent removes the cache again.